**Your tunnel's subdomain is known to one outside party**

The `*.tunnel.anthropic.com` subdomain assigned to your MCP tunnel is visible outside Anthropic and your organization. So are connection timing, byte-volume, a fingerprint of the host running the cloudflared connector, and that host's egress IP address. Request and response payloads for your Model Context Protocol (MCP) servers are not readable by this party, and its use of the metadata is limited by agreement with Anthropic. The party is Cloudflare, supplier of the outbound transport and subprocessor for the Claude Platform research preview.